A school librarian is happy to let Claude manage his task list, but he wants to decide what it can reach, and he wants a clear way to cut it off if he stops using it over the summer.

Taskaid, a personal workspace for task management and day planning listed in the Claude marketplace, signs Claude in with OAuth, an authorization method in which the account holder grants access. During the connection, the librarian approves the access that Claude gets. The approval can be withdrawn: he can disconnect Claude at any time from Taskaid's Settings. When term ends, he opens Taskaid's Settings and disconnects it there.